AI Fluency for Scientists (beta) is a Claude Academy course in which learners build three things. The first is a workspace where Claude already knows their research, so they stop explaining it. The second is an agent that finds the new papers in their field and reports to them every week. The third is a five-task benchmark that shows whether a new model is better at their work.